A company building a vulnerability-triage product runs on Claude Mythos 5. A developer sees that a newer generation exists and prepares a pull request that changes the model ID, unsure whether the company can call the new model at all.

The newer model is Claude Mythos 5.2 (`claude-mythos-5-2`), the counterpart to Claude Fable 5.2. It has the same capabilities as Claude Fable 5.2 and is available only to organizations verified through Anthropic's verification programs, such as the Cyber Verification Program.

Because access is restricted this way, the developer should confirm that the organization has access to Claude Mythos 5.2 before switching model IDs. Once that is settled, the model name change in Python is:

```python
model = "claude-mythos-5"  # Before
model = "claude-mythos-5-2"  # After
```